Sofia uses Claude on a personal Pro plan at home, where it recalls things from her earlier conversations. At the office, on her employer's Team plan, she cannot find the same behavior and wonders whether something is broken.

The feature is Claude's memory, and its availability depends on the plan. Memory is on by default for Free, Pro, Max and Ultra plans on the web, Claude Desktop and Claude Mobile, which is why her personal account has it without any setup.

Team and Enterprise plans work differently: there, owners control whether memory is available. Sofia's next step is to ask an owner of her organization's Team plan whether memory has been made available for its users.